**Q: Estimating effort here: can we just deploy the prebuilt worker for our self-hosted sandbox? Platform is Claude Models on Google Cloud (Anthropic managed).**

Budget for development time, because the prebuilt worker isn't the route on that platform. When you use Claude Managed Agents (beta) through Claude Models on Google Cloud (Anthropic managed), a self-hosted sandbox needs a worker that you write. The worker is the program that carries out the agent's bash and file tool calls on your machines and sends each result back, and it can serve custom tools too. Two more platform rules affect the estimate: your worker uses the platform's credentials instead of an environment key, and self-hosted sessions there can't use memory stores.